An esports tournament site generates its match-report schemas in Go as maps, and a backend engineer has started sketching a hand-written function to rework each map before it goes to Claude. She would rather the SDK handled that step.

The Claude Go SDK has a function for this: `BetaJSONSchemaOutputFormat()`. It applies to structured outputs, the Claude API feature that makes a response from a supported model such as `claude-opus-5-6` follow a JSON schema. Passing a map schema through `BetaJSONSchemaOutputFormat()` has the SDK transform it. The condition is that the function is used on the beta API.

The other route places the `map[string]any` directly in the `Schema` field of `anthropic.JSONOutputFormatParam`. On that route the engineer prepares the schema first: `additionalProperties` set to `false` on every object, unsupported features removed because they return a 400 error, and keywords outside JSON Schema, such as OpenAPI's `nullable`, taken out.